**A sixty-second guess in an astronomy club bot**

After handing Claude a request for an observing plan, an astronomy club's chat bot sleeps for a minute and then posts whatever exists. Short jobs keep members waiting, and long ones get cut off. The earlier Messages API version had a clear test, `response.stop_reason == "end_turn"`, and the developer hasn't found its counterpart in Claude Managed Agents (beta).

The counterpart is the `session.status_idle` event, which the session emits when the agent has nothing more to do. In Python, the bot reads the event stream and breaks on that type:

```python
with client.beta.sessions.events.stream(session.id) as stream:
    client.beta.sessions.events.send(
        session.id,
        events=[{"type": "user.message", "content": [{"type": "text", "text": task}]}],
    )
    for event in stream:
        if event.type == "session.status_idle":
            break
```

The timer can be removed, because the session reports completion itself.